An online marketplace screens new listings with the Claude API before they go live. A developer's proposal shows a single column, dollars saved, for two ideas: queue listings and process them in bulk, and retry rejected outputs with the model working harder. Sellers, meanwhile, expect listings to appear promptly.

Both ideas are real cost levers, and both add latency. Batch processing adds it above all, even though it counts as a free win for output quality. Re-running failures at higher effort also lengthens the wait.

Because this marketplace cares about cost and response time together, the proposal needs a second column: seconds reported beside dollars for each lever. If waiting time turns out to be the actual constraint, the claude-api skill's `latency-optimize` workflow fits better than `cost-optimize`.